Ahead of a meeting with a fund manager, an endowment's investment officer wants to review who took part in past transactions, which funds an investor runs, who has committed money and what the funds hold. PitchBook Premium, a Claude marketplace listing for PitchBook clients, includes deal, investor and fund tools named for these subjects. The deal tools are `pitchbook_get_deal_participants` and `pitchbook_get_deal_cap_table`, where "cap table" is short for capitalization table. The investor tools are `pitchbook_get_investor_funds` and `pitchbook_get_investor_investments`. The fund tools are `pitchbook_get_fund_lp_commitments`, where "LP" stands for limited partner, and `pitchbook_get_fund_portfolio_holdings`. He can bring all six into Claude by selecting "Add to Claude" at claude.com/marketplace/plugins/pitchbook.